**Adapting an AI diligence statement for different audiences**

An AI diligence statement acknowledges AI's role in a piece of work and commits the author to responsibility for the final output. When you draft one with an AI tool such as Claude, you can ask for several versions at once, each suited to a different audience. A typical request asks for a full version for the internal report, 2-3 paragraphs long with specific details about the review process, and a shorter version for the executive summary slide deck, 2-3 sentences that capture the essentials. Any AI tool can be used for this drafting step.